For one person to be entitled to use Claude in a Claude for government deployment, that person needs one unit of entitlement, which is called a seat. These units are grouped: every one of them falls under a seat tier. Organization owners assign seat tiers to users, either one at a time or by directory group.